**How to prepare a first run of the anthropics/healthcare fraud-detection skill**

The fraud-detection skill, which screens Medicare and Medicaid claims for fraud, waste and abuse, needs three inputs: the payer's claims in `corpus.duckdb` (a canonical 6-table schema defined in `claims-schema.sql`), the quarter whose NCCI/PFS rule set is cited against (for example `2026q3`), and the line of business, `medicare` or `medicaid`.

1. Resolve the data root once at the start of the run. State lives at `~/.claude/data/healthcare/fraud-detection/`, outside the plugin install path, which is wiped on upgrade. `$CLAUDE_HEALTHCARE_DATA` overrides the parent directory.

```bash
export CLAUDE_HEALTHCARE_DATA="${CLAUDE_HEALTHCARE_DATA:-$HOME/.claude/data/healthcare}"
```

2. Load the claims. The skill tells Claude to open with "Where do your adjudicated claims live?" and follow `LOAD-CLAIMS.md` until `data-cache/corpus.duckdb` is populated. An existing `.duckdb` that has the canonical tables is used directly. Claude then drafts a brief (corpusDb path, quarter, line of business) and confirms scope.

3. Seed the reference layer that detectors cite against, `data-cache/reference/<quarter>/reference.duckdb`. This is needed only on the first run or for a new quarter; skip it if the file exists. About 34 sources are fetched.

```bash
node "${CLAUDE_PLUGIN_ROOT}/skills/fraud-detection/scripts/fetch-reference.js" 2026q3
node "${CLAUDE_PLUGIN_ROOT}/skills/fraud-detection/scripts/fetch-enrichment.js"
```

Before fetching, make sure `unzip` and `pdftotext` (poppler, available through `brew install poppler`) are on PATH and that real network egress is available. A "Could not resolve host" error for cms.gov or oig.hhs.gov means the command sandbox is blocking the fetch, so re-run it with the sandbox disabled. `REFERENCE-DATA.md` lists source URLs and recovery steps for a failed fetch or missing table.